Recovering an Admin or Owner role that was lost when group mappings were enabled in Claude or Claude Console can start with a change of group membership. What follows depends on the provisioning mode: SCIM needs either the automatic sync cycle or another Admin or Owner clicking "Sync" in the Organization and access settings, while JIT needs a logout followed by a fresh login. The first step in both cases is joining a group that maps to Admin or Owner, which is done in the Identity Provider.